A backend contractor connects Claude Code to her client's gateway and gets a 400 error ending in `Extra inputs are not permitted`. The field it names is `defer_loading`. She is on v2.1.304, having updated earlier to cure a similar error about `context_management`, so she is puzzled that this one doesn't recover.

The two recoveries arrived in different releases. `defer_loading` is a beta-only field belonging to tool search, and the retry for tool search fields begins with v2.1.305. When the rejection names `defer_loading` or `tool_reference`, Claude Code v2.1.305 or later sends the request once more without tool search fields.

She updates Claude Code to v2.1.305 or later. If the client's gateway is dropping the `anthropic-beta` header that enables these fields, she can also ask them to configure it to forward the header.